**Registry API v1 specification**

The Registry API specification is the OpenAPI spec that defines how any Model Context Protocol (MCP) registry, official or private, exposes server metadata. It is owned by the MCP Registry Working Group. For version 1, the group's charter names a specific success criterion: the Registry API v1 specification is finalized and stable. The criterion describes an outcome that the group aims for and has two parts, finalization and stability.